An Amazon advertiser may need advertising cost of sales (ACoS), return on ad spend (ROAS) or contribution-based targets worked out, along with an explanation of the numbers. The Claude marketplace plugin Amazon Ads Optimizer – Automations.app lists a skill for this, which performs the calculations using mature attributed sales. That skill is called `amazon-ads-acos-roas`.